Slower processing is easier for a customer to tolerate when words are already appearing on screen. A developer of a Claude-based support agent can sometimes take advantage of this effect to choose a more advanced model, even one whose base latency (its underlying delay) is higher. What softens the longer processing time is the progressive display of the answer, which streaming provides. Only in some cases does streaming open up this choice.